In Claude Managed Agents on Amazon Bedrock (beta), the directory under `/mnt/memory/` that belongs to a memory store follows the store's name. Memory stores are containers for agent memories that get attached to sessions. When a store is renamed, the new name is used for its directory in the sessions created after the rename. The setting behind this behavior is the `name` body parameter of the Update a Memory Store endpoint.